When a user sends a new message after a tool exchange, the only context window space recovered is that of the earlier thinking tokens. Tool definitions, messages, tool use requests and tool results continue to occupy the window, along with whatever Claude thinks in the current `assistant` turn. This accounting applies on the Claude API to models that strip previous thinking blocks: Opus before Claude Opus 4.5, Sonnet before Claude Sonnet 4.6, and Haiku through Claude Haiku 4.5.